Halfway through a documentation migration, Ingrid wants her terminal back. Her habit in Claude Code is to hand the session over to the Desktop app, send it to the background, or spin off a background copy that keeps working. Today none of these is possible, and the only difference is that she started with the experimental scripted-tool-calls option.

That option is Code Mode, in which Claude writes JavaScript that makes several tool calls in one step. A Code Mode session stays where it started: it can't be moved to the Desktop app, it can't be turned into a background session, and `/fork` can't start a background copy of it. Ingrid finishes this migration in the interactive terminal session. For work she expects to hand off later, she starts `claude` without setting `CLAUDE_CODE_EXPERIMENTAL_CODE_MODE`, since Code Mode is off by default.